A bicycle repair shop owner named Dev wants staff to log each incoming bike with its owner, its problem and a promised date. What he pictures is a form with fields to fill in, and he isn't sure what to call it when he asks Claude.

Claude has named kinds of artifacts for common work: Claude Docs for documents, Claude Slides for presentations and Claude Design for designs, among others. Dev's intake form matches none of these, so a custom artifact is the right choice. That is an interactive page Claude builds for the specific request, such as an interactive tool or an intake form.

He has two ways to ask. He can name the kind in his request ("Make a custom artifact for repair intake"), or he can describe the work and let Claude pick the kind that fits the task.